**`AssumeConsole` in three points**

`aws-external-anthropic:AssumeConsole` authorizes a principal to open the Claude Console for its Claude Platform on AWS organization.

- **Entry point:** sign-in starts from the Claude Platform on AWS service page in the AWS Console and goes through the federation flow.
- **Resource:** the action does not bind to a workspace ARN, so the granting statement needs `Resource: "*"`.
- **Audience:** the resulting session spans the whole organization, not one workspace, so only principals who may see and act on the whole organization should receive it.